A logistics developer routes Claude API traces through a company gateway that expects a long bearer token plus several routing headers. Before scripting the setup, he needs to know whether all of it will fit.

A telemetry destination, which tells the Claude API where to send OpenTelemetry spans and how to authenticate, has four limits on its request headers:

| What is limited | Maximum |
| --- | --- |
| Number of headers | 20 |
| One header name | 128 bytes |
| One header value | 4,096 bytes |
| All names and values combined | 16,384 bytes |

The combined cap can be hit while every individual header is valid. Four values of 4,096 bytes already add up to 16,384 bytes, which leaves nothing for their names. The developer should confirm that the token is no longer than 4,096 bytes, then total the bytes of all names and values before passing them as `headers`.